**Code review: an archive script for Managed Agents on Amazon Bedrock**

A teammate submitted this draft for archiving a Claude Managed Agents session through the beta Archive Session endpoint on Amazon Bedrock:

```bash
curl https://bedrock.$AWS_REGION.amazonaws.com/anthropic/v1/sessions/$AGENT_ID/archive \
    --aws-sigv4 "aws:amz:$AWS_REGION:bedrock" \
    --user "$AWS_ACCESS_KEY_ID:$AWS_SECRET_ACCESS_KEY"
```

**Wrong identifier.** The only path parameter is `session_id`, a string that uniquely identifies the session to archive. Session IDs look like `sesn_011CZkZAtmR3yMPDzynEDxu7`. The draft puts an agent ID in that position.

**Missing method.** Archive Session is a POST, so the command needs `-X POST`. Leaving out a body was correct, since the reference request sends none.

**Signing differs from the reference request.** The draft correctly signs with AWS Signature Version 4 for the `bedrock` service and supplies the key pair through `--user`. The reference request also sends the header `x-amz-security-token: $AWS_SESSION_TOKEN`, which the draft drops.

**Anthropic headers, not blocking.** The endpoint accepts two headers, and both are optional. `anthropic-version` is a string, and `anthropic-beta` is an array of AnthropicBeta values. The reference request sets them to `2026-10-21` and `managed-agents-2026-04-01`, and the reviewer suggested doing the same.

The revised command:

```bash
curl https://bedrock.$AWS_REGION.amazonaws.com/anthropic/v1/sessions/$SESSION_ID/archive \
    -X POST \
    -H 'anthropic-version: 2026-10-21' \
    -H 'anthropic-beta: managed-agents-2026-04-01' \
    --aws-sigv4 "aws:amz:$AWS_REGION:bedrock" \
    --user "$AWS_ACCESS_KEY_ID:$AWS_SECRET_ACCESS_KEY" \
    -H "x-amz-security-token: $AWS_SESSION_TOKEN"
```